The `supplier-selection` skill in Anthropic's StockPilot workshop opens with the position that "Ranking suppliers is arithmetic, not judgment." It therefore instructs Claude to write a short Python script and run it through code execution. The skill rules out three alternatives: reasoning about the ranking in prose, calling a tool once per supplier, and comparing quotes by describing them.